**I believe `/feature-dev` wraps up with a recap that lists the changed files. Correct?**

Correct, and the recap covers more than files. Phase 7, Summary, is the last phase of the `/feature-dev` command in the Feature Development Plugin, and its goal is to document what was accomplished. Claude is instructed first to mark all todos complete. It then writes a summary with four parts: what was built, the key decisions made, the files modified, and suggested next steps.